Someone may tag `@Claude` in a place where neither the Slack channel nor the Slack workspace has an agent scope, meaning an overlay of settings bound to that surface. The mention still resolves, because each organization has exactly one agent to fall back on when nothing narrower matches. Anthropic's claude-tag-troubleshoot plugin, in its `config-guide` skill, calls this fallback identity the org-level agent.